**`CLAUDE_CODE_DISABLE_MODEL_ACCESS_FALLBACK`**

`CLAUDE_CODE_DISABLE_MODEL_ACCESS_FALLBACK` concerns the case where a model isn't available to the account and Claude Code would retry the request on another model. To have the request fail instead, set it to `1`:

```bash
CLAUDE_CODE_DISABLE_MODEL_ACCESS_FALLBACK=1
```

Also remove any fallback model chain, the list of backup models configured with the `--fallback-model` flag or the `fallbackModel` setting.